The effort parameter controls how deeply Claude Fable 5.2 and Claude Mythos 5.2 think. Both models support all five effort levels. A Messages API request that doesn't choose a level runs at the default, which is `high`. This matches Claude Fable 5.1, so moving from that model to `claude-fable-5-2` doesn't change the default effort.